An operations lead at a game studio is writing a short internal summary before her team adopts Claude Fable 5. She knows that prompts are kept for a time, and she wants to state how that stored data is protected and how the studio would hear about a breach.

Claude Fable 5 is a Covered Model, a Claude model that Anthropic has designated for additional safeguards, with prompts and completions retained for at least 30 days by default. That retained data is protected by Anthropic's documented information security program. Breach notification happens in accordance with the organization's agreements with Anthropic and with Anthropic's Data Processing Addendum.

For the notification terms, she should consult the studio's own agreements with Anthropic and the Data Processing Addendum. Further questions about Anthropic's security and privacy controls go to the studio's Anthropic account team.